Suppose a podcast hosting company wants confidence that Anthropic's record of access events hasn't been edited, and a developer proposes asking Anthropic's API whether everything checks out. That plan trusts the party being checked.

The Access Transparency transparency log, a beta feature for eligible customers read through the Compliance API, is meant to be verified on your own infrastructure. Treat everything the API returns as untrusted until it verifies against two things you hold:

- **The origin**, a fixed string you derive from your organization UUID: `axt.anthropic.com/<your organization UUID>`.
- **The checkpoint from your last run.** A checkpoint is a short signed statement that commits to every log entry so far through a Merkle tree hash.

Run the check on a machine the podcast company controls, build the origin yourself, and keep the previous checkpoint in your own storage.